**Windsurf is missing from the `/ide` menu in Claude Code. Where did it go?**

It is there under a different name: look for Devin Desktop. The editor rebranded, and Claude Code 2.1.162 (June 3, 2026) followed by renaming Windsurf to Devin Desktop. The rename was applied in three places, namely the `/ide` menu, `/terminal-setup`, and `/scroll-speed`. Wherever you previously saw Windsurf in any of those three, the same editor is labeled Devin Desktop from 2.1.162 onward, so choose that entry in the `/ide` menu.